Silence during many consecutive tool calls, an opening tool call with no explanation, or a closing offer to continue while steps remain undone can all appear with no change to your code. An early stop on a long, multistep task may also take the form of a list of leftover work or a halt at an ordinary obstacle, and `low` and `medium` effort produce such stops more often. These are known behaviors of Claude Fable 5.2.